**The notice after deleting a thread in a project**

Deleting a Cowork thread from its menu in the project keeps Claude's files with the project, with some changes. Certain files, such as hidden ones, are renamed, and links to other files are left out. The app reports this after the delete if it happened. One case skips the notice: if one of the thread's files is open in another program, the delete can fail after the files were kept. Threads exist where an organization deploys Claude Desktop with its own model provider and has the project coordinator on.